Before a meeting with her business partner, a salon owner wants a quick view across the company. Her cash figures live in Xero and her sales run through Square, and she normally checks them separately.

The `business-pulse` skill in the Claude for Small Business plugin produces a one-page, cross-functional business snapshot for owners of small and medium-sized businesses (SMBs). Different parts of the page draw on different systems. Cash position comes from the ledger, which can be MYOB, NetSuite, QuickBooks, Xero, or Zoho Books. Sales trend comes from PayPal, Square, or Stripe. In the salon's case, Xero supplies the cash position and Square supplies the sales trend, and both appear on the same page.